**Memory tool: returning errors with `is_error`**

`is_error` is the field on a `tool_result` block that marks a failed memory tool operation on the Claude API. The memory tool is client-side, so your application runs Claude's file request and reports the outcome. For a failure, set `is_error` to `true` and place the error message in `content`:

```json
{
  "type": "tool_result",
  "tool_use_id": "toolu_01C4D5E6F7G8H9I0J1K2L3M4",
  "content": "Error: The path /memories/notes.txt does not exist",
  "is_error": true
}
```

The memory tool's error-handling patterns are similar to those of the text editor tool.